**Q: Agents versus workflows: covered in the Vertex AI Claude course?**

Yes. "Agents and workflows" is the last topic module of the Claude Academy course "Claude on Google Cloud", and one of its lessons is titled "Workflows vs agents". Leading up to that comparison, the module teaches three kinds of workflow in separate lessons: parallelization workflows, chaining workflows and routing workflows. On the agent side, it has lessons on agents and tools and on environment inspection. The "Quiz on agents and workflows" ends the module, and the course's final assessment quiz comes next.